**Briefing: Cotality's MCP server in the Claude marketplace**

*What it is.* Cotality's MCP server has a listing in the Claude marketplace, where it is presented as a way to access Cotality's property and location intelligence from within Claude. The server's capabilities are offered as tools, each of which is a named operation such as looking up a property or retrieving a risk measure.

*Which work it serves.* Cotality says that the server gives access to property data and analytics for real estate, mortgage, insurance, lending and appraisal workflows, along with many others. The company also states that the intelligence available through the server continues to expand.

*How the tools are organized.* The listing names 21 tools. Every name starts with one of six prefixes followed by a hyphen, and the tools are distributed as follows:

- `at-`: three tools
- `clip-`: two tools
- `hazard-`: nine tools
- `pd-`: one tool
- `pr-`: five tools
- `pv-`: one tool

The `hazard-` group is the largest, and it combines with the `pr-` group to make up 14 of the 21 tools.

*How to get access.* The listing shows an "Add to Claude" link, and it also carries an instruction about access: users are told to contact Cotality's support or its sales team.